Five minutes of overlap seemed generous to the developer of a natural-language-to-SQL tool on the Claude API. His poller reads the Compliance API Activity Feed in `created_at` windows, and most activities are indexed within the usual 1-minute lag. Then he adds the records of Anthropic staff viewing or preserving content to the same job.

Those records come from Access Transparency, as the activity types `anthropic_access` (a human view) and `cmek_preserve` (content preserved). They do not follow the 1-minute indexing lag. Either type can become visible as late as 2 business days after its `created_at`, so a five-minute overlap can skip a late-indexed event.

For these two types, he sets each window's `created_at.gte` at least 2 business days before the previous window's `created_at.lt`. Because overlapping windows return repeats, he discards duplicates by `id`, the activity's unique identifier.